**`CLAUDE_CODE_SESSION_ACCESS_TOKEN` is not a login**

`CLAUDE_CODE_SESSION_ACCESS_TOKEN` holds the signed session token in Claude Code self-hosted environments (public beta, Team and Enterprise plans), and that token identifies the user or service identity that created the session. It must not be treated as though that creator had logged in directly. The reason is where it is kept: an environment variable inside the session, which any code Claude runs, and any tool or MCP server the session starts, can read and present to your services.